The `developer` and `user` roles share the same limited access to risk detection, the self-hosted Claude Managed Agents feature that flags risky agent sessions. Either role can run a check. Neither can turn risk detection on or off, select the agents whose sessions it covers, see what a check cost, or dismiss a flagged session. Those four actions belong to the `admin` role, which can run a check as well.